**A nested loop over `results` stops working**

Code for Claude's legacy Usage and Cost API typically iterates over time buckets, oldest first, then over each bucket's `results` list, reading a dimension and a metric from the same entry. It can count on a bucket existing even for an idle period. Neither assumption holds in the beta Usage and Cost Analytics API. Combinations lacking usage or cost are simply absent, and ordering follows `order_by`. One loop over rows is enough: read the period from `starting_at` and `ending_at`, dimensions from `group`, and metrics from `usage` or `cost`.